**Worked example: running the quick diagnostic workflow on a Zoom web integration**

Suppose a page built on Zoom Meeting SDK Web v5.0.0 cannot join a meeting. The Zoom plugin in Anthropic's knowledge-work-plugins repository offers a five-step workflow, and the developer takes it in order.

*1. Check the browser console for errors.* It shows "Signature is invalid" (Error 3712).

*2. Verify that the signature is valid and not expired.* Four causes are listed for 3712. The developer compares the SDK Secret with the value under Zoom Marketplace > App > App Credentials, and it matches. The signature was generated minutes ago, well inside the default 2-hour expiration. The signing code already uses the required algorithm:

```javascript
jwt.sign(payload, secret, { algorithm: 'HS256' });
```

That leaves the format. The page sends a bare `"eyJhbGc..."`, which is the pre-5.0 form. According to the plugin's guide, v5.0.0 and later need the appKey prefix, `"appKey:sdkKey.eyJhbGc..."`. With the prefix added, the join succeeds.

*3. Check COOP/COEP headers for HD features.* Video is now stuck at low resolution, a symptom the guide attributes to `SharedArrayBuffer` being unavailable. Logging `window.crossOriginIsolated` and `typeof SharedArrayBuffer === 'function'` is the diagnostic. The developer adds the two headers:

```
Cross-Origin-Opener-Policy: same-origin
Cross-Origin-Embedder-Policy: require-corp
```

*4. Verify that the SDK version is supported.* The developer confirms this for the version in use.

*5. Test in Chrome or Edge first.* The guide names these as the most compatible browsers, so the retest starts there.